Service account and federation resources (`anthropic_service_account`, `anthropic_federation_issuer`, `anthropic_federation_rule` and related types) are invisible to a login or federation profile that lacks the `org:admin` scope. In Anthropic's beta Terraform provider on the Claude API, a plan, apply or destroy that reaches them stops with an error and keeps them in state. The error is no proof of deletion, so don't run `terraform state rm`. Give their provider block an `org:admin` credential and plan again; any that really are gone appear as proposed creations.